Callum, a computer science student, allowed his terminal to record the screen so that Claude Code could test his coursework app. The request for macOS permissions keeps coming back anyway, as if he had granted nothing.

The prompt belongs to computer use, the Claude Code CLI feature that lets Claude see and operate macOS apps (Pro, Max and Ultra plans; public beta on Team and Enterprise). It needs two permissions: Accessibility for clicking, typing and scrolling, and Screen Recording for seeing the screen. After Screen Recording is granted, macOS may require Claude Code to be restarted.

Callum's first step is to quit Claude Code completely and start a new session. Should the prompt persist, he opens **System Settings > Privacy & Security > Screen Recording** and confirms that his terminal app is both listed and enabled.